Raising a model's rate limits can reduce one kind of leftover refusal on the Claude API. With the server-side fallback beta, a refused request may still come back as a refusal because the model recommended to take it was rate limited or overloaded. The other remedy is sending the same request directly to that model. You can recognize this case, and find the model to target, because the refused response names it in `recommended_model`.